A founder who pays the model bill himself wants to know what he will spend before letting a tool restructure his agent, and he does not want a surprise charge.

The single agent loop kit (GitHub repository anthropics/single-agent-loop-kit) has two kinds of cost. The audit, which inventories every subagent, reads code and costs what a Claude Code session costs. Eval runs are different: they call his model for every task, every rep (repeat) and every version being scored. For that reason the kit's single-agent-loop skill asks before every paid run and gives a token estimate based on runs it has already measured. The README recommends starting with ten tasks and two or three reps.